For two weeks, a browser extension that explains web server log lines has shown an empty popup now and then. Its developer checked the backend first: the `except` block around the Claude API call never ran, and the automatic retry counter never moved.

Both signs point to a refusal, the response that Claude Platform returns when a safety classifier (a check on requests and responses) declines a request. A refusal arrives with HTTP status 200, so error handlers treat it as a success and automatic retries skip it. Detection is the app's job, and it belongs ahead of any code that reads `content`. In the Anthropic Python SDK:

```python
if response.stop_reason == "refusal":
    print("This request was declined.")
else:
    for block in response.content:
        if block.type == "text":
            print(block.text)
```

With that test in place, the extension can display a message where the blank popup used to be.